Text content is one of the item types allowed in the `content` field of a tool result in the Model Context Protocol (MCP), specification version 2026-07-28. The item sets `type` to `"text"` and puts the string itself in a property that is also named `text`. Like the other content types, it can carry optional annotations about audience, priority and modification time.

```json
{
  "type": "text",
  "text": "Tool result text"
}
```